A developer at a freight company has written a long chain of keyword checks. If a dispatcher's message contains "where" or "late", his code calls a shipment lookup function. The checks keep missing phrasings, and he would rather have Claude judge when a lookup is needed.

In the Model Context Protocol (MCP), that job belongs to tools, one of the three core server primitives alongside resources and prompts. Tools are model-controlled. Claude alone decides when to call these functions, and Claude uses the returned results directly to accomplish the task.

He can expose the shipment lookup as a tool on his MCP server and leave the timing to Claude. When a dispatcher asks about a delivery, Claude chooses whether to call the function, then works with the result in its answer.